**Q: I've lost track of which plugin marketplaces I added to Claude Code and where they came from. Is there a quick way to see them?**

Run this in your shell:

```bash
claude plugin marketplace list
```

It shows every marketplace you've added, meaning each place Claude Code can install plugins from, together with its source. The output begins with `Configured marketplaces:` and gives one `Source:` line for each marketplace. If you haven't added any, Claude Code prints `No marketplaces configured` instead. Add `--json` when you want the list as JSON rather than text.